**How do I turn skills on or off for an Agent SDK run? All, some, none.**

Use the `skills` option on `query()`. In the Claude Agent SDK it determines which discovered Agent Skills Claude may invoke in the main conversation, and it takes three forms:

- `"all"` lets Claude invoke every skill the SDK discovered.
- A list of skill names, such as `["pdf", "docx"]`, allows just those.
- An empty list, `[]`, lets Claude invoke none.

For example, this Python configuration allows no skills:

```python
options = ClaudeAgentOptions(skills=[])
```

Keep the scope in mind: the option covers the main conversation. Restricting the list doesn't restrict subagents, and it doesn't stop a skill from being dispatched by name with `/<name>` in a prompt.